**`mcp-server-dev` skills outside Claude Code**

The `mcp-server-dev` skills, a reference set of agent skills for Model Context Protocol (MCP) development, are not limited to Claude Code. For another agent there are two routes. One is to check that agent's skills or extensions catalog. The other is to clone the skill directories, each made up of `SKILL.md` plus `references/`, from `plugins/mcp-server-dev/skills` in the `anthropics/claude-plugins-official` GitHub repository into the agent's skills location.